Suppose an extractor links the right two entities but labels the link "destroyed" where "commanded" or "was commander of" would be accurate. The link would still be scored as a true positive, because predicate wording plays no part in the match. What matters is that the two canonicalized endpoints, the normalized entity names, agree with a (source, target) pair in the hand-labeled gold set. That is how the knowledge graph evaluation in Anthropic's claude-cookbooks repository matches relations.